AI Fluency for Scientists (beta), a Claude Academy course, gives a prompt for getting a checkable ranking from Claude in place of a bare pick. It is sent in the chat where five experiments were brainstormed:

```
Build me a prioritization model for my five experiments that I can edit. List the assumptions you are making. Let me change any assumption to see how the ranking changes.
```

The user then changes one assumption that is wrong for them and sees whether a different experiment comes out on top.